**The checkpoint response, line by line**

`GET /v1/compliance/transparency_log/checkpoint` serves the newest checkpoint of the Access Transparency transparency log (beta, Compliance API) as `text/plain` in C2SP signed-note form. An illustrative response with one signature:

```text
axt.anthropic.com/25f6429a-3293-49bf-afed-cb312911554b
1207
C6C4HzGRqDNlbu54LWCvpDX0NcB5DRTmLcjM4u5vWUI=

— axt.anthropic.com/25f6429a-3293-49bf-afed-cb312911554b q83vATBFAiEAvL8m…(base64)…
```

Line one is the origin, line two the tree size in decimal, line three the base64 root hash. A blank line follows, then one signature line for each signing key, opened by an em dash (U+2014).